A research note that brings together an industry overview, a competitive landscape, a trading-comps spread of the peer set and a thematic ideas shortlist is one output available from the Market Researcher plugin in the Claude marketplace. Such a note covers either a sector or a theme. Among the plugin's components, the one that produces this research and packages it as a note is market-researcher.